An analytics dashboard encodes its whole filter set in the address, and some links run to thousands of characters. A developer whose reporting agent runs on `claude-opus-4-8` sees that the longest addresses arrive shortened, and wonders what else gets cleaned.

Very little does. The browser toolset class in the Python and TypeScript SDKs (beta) treats three kinds of URL alike: each tab's URL, each download's URL, and the URL returned by the driver's `navigate`. The SDK makes three edits. Line breaks and other control characters become spaces, the ends are trimmed, and each URL is cut at 4,096 characters.

The SDK doesn't parse these URLs. A username or password in one, the path in a `file:` URL and the contents of a `data:` URL all reach Claude as the driver wrote them. Removing any of that is up to the driver.